Analysts at an insurance broker rotate between teams, and the developer of the rotation tool wants a person's Claude Enterprise (claude.ai) permissions to follow their group membership. That is the `managed` role: a managed member's permissions are granted through the custom roles attached to their groups. The other role that the Claude Admin API can assign is `user`, a standard member.

`POST /v1/organizations/users/{user_id}` sets either one. In the Python SDK:

```python
client = anthropic.Anthropic()

user = client.organization.users.update("user_01AbCdEfGhIjKlMnOpQrSt", role="managed")

print(f"role: {user.role}")
```

The Enterprise Admin API key needs `write:members` for any role change. A change to `managed` also needs `write:rbac_groups`. Members with administrative roles can't be changed here, and updates return 400 if the identity provider manages roles.